**Every replayed request suddenly reports a break**

An engineer testing Claude Opus 5.5 conversations deletes the code execution tool from a capture so that it cannot run, and then all replayed requests fail the preserved-thinking check. The deletion caused it: the Claude API verifies that the tool set matches the one in place when each thinking block was produced, and the resulting break is `tool_set_changed`. The fix is to restore the tool and disable calls through a field the check ignores, by setting `tool_choice` to `none`.